**Letting Claude build and run your iOS app again**

If Claude's simulator tools in Claude Code Desktop on macOS refuse to build or run your app because Bash sandboxing and strict sandbox mode are on, two changes lift the block. Open **Settings > Code** (it may appear as **Settings > Claude Code**) and switch off **Strict sandbox mode**. Then check every user, project, and local settings file, and delete `"allowUnsandboxedCommands": false` from its `sandbox` object wherever it remains. The tradeoff reaches beyond the simulator, because Claude gains the ability to retry shell commands outside the sandbox. The iOS Simulator pane is a public beta.